An independent game developer wants to sell a compiled video converter from her download page, and she wonders whether buyers must also receive the code it was built from. The converter is built on FFmpeg 7.0.2, which the THIRD_PARTY_NOTICES.md file of the anthropics/skills GitHub repository lists under the GNU General Public License v3.0.

Section 6(d) of that license covers her case. She may convey object code, the work in non-source form, by offering access from a designated place, gratis or for a charge. In return she must offer equivalent access to the Corresponding Source in the same way, through the same place, at no further charge. Corresponding Source means all source code needed to generate, install, run and modify the work. She need not require buyers to copy it along with the object code, so a buyer may take the program alone.